# Release checklist: plugins and MCP servers that connect mid-conversation

Use this list for a Claude API application on a model with preserved thinking, such as Claude Sonnet 5.5 or Claude Fable 5.2. On these models, editing content that precedes existing thinking can make that thinking invalid, and the request can then fail the prefix check with a 400 error.

1. **The `tools` array is identical on every request.** It comes before all of the thinking, so adding, changing, or removing an entry invalidates that thinking. Rewording a single sentence of a description counts as a change. Deferred tools are the exception.

2. **A newly connected MCP server or plugin is announced by appending.** Its tools arrive in a system message, meaning a `role: "system"` entry in `messages`, that carries a `tool_addition` block. Taking a tool away uses a `tool_removal` block in the same manner. The request includes the beta header that applies to the case, and the model must be one that accepts system messages.

3. **System messages sit in a legal position.** Each one follows the newest user message, including a user message that holds tool results. If a plugin connects while Claude's turn is the last entry, the code waits until the next user message exists. Breaking the placement rules returns a 400 error.

4. **A request without tool use keeps its tool definitions.** It sends this field and leaves `tools` as it was:

```json
{ "tool_choice": { "type": "none" } }
```

5. **Hard limits live in the tool runner.** A system message that declares read-only mode doesn't guarantee that Claude follows it. The code that executes tool calls has to refuse the writes itself.